Tomasz, a grant writer, relies on a skill he added to Claude months ago. After the interface changed, the separate Skills tab was gone, and he worried that he could neither run the skill nor pass it on to a colleague.

Both are still possible. In Claude's unified Plugins experience, skills work as plugins. To use one, he clicks the "+" button or types "/" in chat. Sharing skills continues to be supported, so his colleague can still receive it. To see it in a list, he opens Plugins from the sidebar and applies the quick filter for skills.

This applies once the Plugins page reaches an account: now on Free, Pro, Max, and Ultra plans, gradually from November 30, 2026 on Team plans, and in the following weeks on Enterprise plans.